**Five use cases of the Livestorm plugin compared**

The Claude marketplace listing for Livestorm, a plugin for managing and analyzing webinars from Claude, illustrates the product with five use cases. Each has a heading and one example prompt. The table sets them side by side.

| Use case | What the example prompt asks for | Time it refers to |
|---|---|---|
| Event & Session Management | A product demo event with a morning and an afternoon session | Next Wednesday |
| Attendee Registration | Registration of 50 signups for a product webinar | Thursday |
| Engagement & Lead Scoring | Registrants who attended more than 30 minutes, ranked by engagement | Yesterday's webinar |
| Event Impact Analysis | Attendance and registration numbers, so the user can calculate the show-up rate | Last month's events |
| Team Management | All team members with the admin role across the Livestorm organization | None given |

The first two prompts ask for a change in Livestorm: a new event in one case and new registrations in the other. The last three ask for information to be returned.

Engagement & Lead Scoring and Event Impact Analysis both look back at events that are over, at different scales. The first ranks individual registrants from a single webinar, and the second gathers numbers across a month of events. Both prompts involve registration and attendance together. The listing describes this kind of combination in general terms: it says that Claude cross-references registration, attendance and session activity within a single conversation, and that raw event data is thereby turned into next steps for marketing and sales.